**Questions about observing prefix check failures on the Claude API**

*What is being observed?* The prefix check fails when `system`, `tools`, or an earlier message changed after Claude produced a thinking block. On Claude Fable 5.1, Claude Opus 5.5, Claude Sonnet 5.5, and Claude Haiku 5.5, with `prefix_mismatch_behavior` unset, such a request gets either a 400 error or no error.

*How can I force a failure to see which I get?* Use a conversation containing a thinking block from one of those models, and alter or add its `system` prompt. Send it to that same model with the `thinking-binding-controls-2026-08-01` beta header and no `prefix_mismatch_behavior`.

*How do I read the response?* The phrase `bound to a different conversation` in a 400 error marks a rejection. A 200 response whose `input_transformations` array lists `thinking_mismatch_allowed` entries shows that failing blocks got through to Claude.

*My 200 response has an empty array. Is that a pass?* It shows only that no block failed, so the test revealed nothing. Verify that a thinking block from that model is in the conversation.

*Can I test once and code for that outcome?* No. The result applies to that request alone, and later requests may differ, so handle both cases.

*How do I catch the no-error case in live traffic?* Send the same beta header on production requests, keep the setting unset, and record `input_transformations` from each response. The header adds the array and leaves the model's input unchanged.